Late on a Friday, a ski-resort company concludes that one of its four iPhone apps has been compromised. All four reach Claude without API keys under a single registration, and the on-call engineer wants to switch off just the bad one until Monday.

These apps use App Attest, and the way to stop a compromised or retired app is to revoke its app integration, the registration in the Claude Console. Revoking is not a pause and does not single out one app. It is permanent and covers every bundle ID in the integration, so all four apps lose Claude API access. Outstanding tokens are revoked, and devices can no longer request new ones.

To restore access, the company creates a new app integration and updates the apps to use its client ID (`clid_...`).